**I've always understood that Claude's tool result clearing kicks in only at a fixed 100k tokens. That's too late for my app. Am I stuck with it?**

No, 100,000 input tokens is only the default. In the Claude API's context editing beta (header `context-management-2025-06-27`), the `clear_tool_uses_20250919` strategy has a `trigger` option that defines when it activates: once the prompt exceeds the threshold, clearing starts. To begin at half the default size, write this Python edit:

```python
{
    "type": "clear_tool_uses_20250919",
    "trigger": {"type": "input_tokens", "value": 50000},
}
```

Tokens are not the only unit available. The `trigger` value can be specified in either `input_tokens` or `tool_uses`, so you can tie activation to the number of tool uses instead of to prompt size.